**How many genes should go into an scvi-tools model, and how do I pick them?**

The scvi-tools skill in Anthropic's bio-research plugin says to use 2000-4000 highly variable genes (HVGs), and lists this among its critical requirements. Its example code selects 2000, the low end of that range, and then subsets the AnnData object to those genes:

```python
sc.pp.highly_variable_genes(adata, n_top_genes=2000, batch_key="batch", layer="counts", flavor="seurat_v3")
adata = adata[:, adata.var['highly_variable']].copy()
```

The first line works from the `counts` layer, passes `batch` as the batch key and uses the `seurat_v3` flavor. The second line keeps only the genes flagged in `adata.var['highly_variable']` and makes a copy of the result.